**Connect storage dialog: allowed Google Cloud regions**

**Connect storage**, a dialog in the Claude Console, contains a **Google Cloud region** list, and any entry in it is valid for a customer-owned bucket under Enterprise Frontier Safeguards (beta). Customer-owned storage holds a workspace's Sealed Safety Data in your own cloud account. The region you select settles where your cloud provider keeps the bucket's objects. Model inference runs where it did before, and the place where Anthropic processes your data doesn't change either.